**Choosing a neighboring skill in the Zoom plugin**

Live media and transcript streams during active meetings are the subject of `zoom-rtms`, while recording and meeting workflows driven by events fall to `zoom-webhooks`. Patterns for implementing OAuth live in `zoom-oauth`. Deterministic REST API access, including meeting CRUD such as creating, updating or deleting meetings, goes to `zoom-rest-api` as a handoff from MCP. These four make up the related-skills list of `zoom-mcp`, a skill in the Zoom plugin in Anthropic's knowledge-work-plugins repository.